Every placeholder left in a student's practice profile should reflect a deliberate choice to skip, "not a question that scrolled past because they paused to think." To ensure this, Claude goes back over the interview before saving, names each skipped or placeholder item, and asks whether the student wants to complete it now or leave it open. The ban on silent gaps comes from the cold-start-interview skill, the setup interview for the law-student plugin in Anthropic's anthropics/claude-for-legal repository.